Whether a dashboard that a user has open in Claude stays in place after the next tool call depends on where it is. In the side panel, only a newcomer from the same connector takes its place. In full screen, a newcomer from any connector can do so. In both cases the newcomer must support the `fullscreen` display mode. The newcomer is a fresh MCP App view, a rendered instance of an app's UI, which Claude creates for every new tool call.